System content placed in the middle of a conversation became supported in Anthropic's Ruby SDK on 2026-05-28, when version 1.44.0 added mid-conversation system blocks. That release also exposed details about output tokens in a response's usage data through `usage.output_tokens_details`. On 2026-06-24, version 1.50.0 taught the Ruby client to handle another type of streaming event, named `system.message`.